From about a week to one or two days at most: that is the reported change in the time needed to fix, test, and redeploy a production AI agent after an error like wrong pricing or incorrect legal language. Most of the old week went to manual work, according to software engineer Clara Park, because each AI engineer generated and labeled test conversations in a separate Python notebook. Consolidating that work into a single tool shared by all engineers brought the time down. The company is Delight.ai, and the drop followed its adoption of Claude Code.